**I look at `stop_reason` on the idle event to spot refusals. A reviewer flagged that as incomplete. What's missing?**

You're skipping `stop_details`. When a Claude Managed Agents (beta) session emits `session.status_idle`, the event that signals the agent has nothing more to do, inspect both `stop_details` and `stop_reason`. If either one has the type `refusal`, count the turn as refused.

Field names differ by SDK. Java and PHP use `stopDetails` and `stopReason`, and C# and Go use `StopDetails` and `StopReason`.

Even with both checks, keep one limit in mind: a refusal that gives no details can look like an ordinary end of turn. Get this handling in place before you move the agent to a new model.